**My text extraction returns an empty string**

*For a succeeded Claude batch reply in Ruby I filter the blocks with `block.type == "text"` and join them. The output is always `""`. Is the reply empty?*

The filter is the likelier culprit. Types in the Claude Ruby SDK are Symbols, so a text block's `type` is `:text`, and your String comparison drops every block. For a Message Batch result whose type is `:succeeded`, the reply's content blocks are in `result.message.content`. Keep the text blocks and join them like this:

```ruby
text = result.message.content.filter_map { |block| block.text if block.type == :text }.join
```

`filter_map` skips any block of another type, and `join` produces one string. Look at `result.message.stop_reason` too, because `:succeeded` also includes refused and cut-off replies.